**The breakdown chain stops at step 4. That's an approval gate the plugin enforces, isn't it?**

It isn't. In the breakdown-to-next-report skill from the Claude for Manufacturing plugin, step 4 is where the technician works through the ranked list of likely causes. The skill says this pause "is not a gate the plugin enforces." The chain pauses there by nature, because a person is working at a physical machine. Until the technician is done, the chain simply has nothing to do.